**Our platform team handles infrastructure and I handle app code. What should they finish before I touch the Claude client in our Google managed to Anthropic managed migration?**

Three steps come before the code change when moving from Claude Models on Google Cloud (Google managed) to Claude Models on Google Cloud (Anthropic managed):

1. **Account:** complete every account setup step.
2. **Access:** grant `roles/claude.user` to each identity that will call the new offering, and set the project and workspace ID as environment variables.
3. **SDK:** install the package that provides the new client.

After those, you replace the import and the client. If any workload relies on a zero data retention (ZDR) arrangement, review the Anthropic managed offering's data retention terms before moving it, since an arrangement on another Anthropic organization doesn't carry over.